`ReadRetentionPrefixes` opens the `anthropic-read` policy, which the Enterprise Frontier Safeguards (EFS) Terraform file attaches to the read role of a customer-held Amazon S3 bucket. It allows `s3:GetObject` and `s3:GetObjectVersion` on `slab/`, `media/`, `slab-manifest/` and the same three folders under `safeguards-data/`. The next statement, `ListRetentionPrefixes`, permits `s3:ListBucket` and `s3:ListBucketVersions`, restricted by an `s3:prefix` condition to those six locations. The last, `DecryptThroughS3`, grants `kms:Decrypt` only through S3. No statement in the policy permits a write or a delete.